**External ID: needed to assume, not to set a source identity**

Two STS actions are open to Anthropic's AWS account on the transcripts and review roles of an Enterprise Frontier Safeguards (EFS) Amazon S3 bucket. Both require the caller to belong to Anthropic's AWS organization (`aws:PrincipalOrgID`), use an allowed `sts:SourceIdentity`, match the role's caller ARN pattern, and not be a role under a path. Only `sts:AssumeRole` also requires the matching `sts:ExternalId`; `sts:SetSourceIdentity` does not. The Terraform trust statements are `AnthropicRolesAssumeWithExternalIdAndPurpose` and `AnthropicRolesNameTheirPurpose`. They can be read in the review-only copy, but the customer runs only the file from the **Connect storage** dialog box.